Sofia has settled on hosting her Model Context Protocol (MCP) server remotely, since it wraps the cloud API of her company's inventory service. She doesn't want to assemble the project skeleton by hand, and her team is still debating whether to run it on Cloudflare or keep it portable across hosts.

The reference `build-mcp-server` skill, part of the `mcp-server-dev` plugin of agent skills, covers both options. For the remote Streamable HTTP path, which is its default for servers wrapping a cloud API, the skill includes scaffolds for Cloudflare Workers and for portable Express/FastMCP setups. Sofia asks her coding agent, with the skills installed, to help build the MCP server and answers its discovery questions. Whichever way her team's debate ends, the skill has a matching scaffold to start from.